Before judging what an AI tool does for a creative project, a learner in Claude Academy's AI Fluency for Creative Work course first records what the project costs. The learner picks a single real project, divides it into the stages it actually has, and states the Time, Effort and Resources spent on each one. This is the opening step of the exercise called the Production Lens Audit.